# How to Go from Preprocessed Data to Joint Clusters with MultiVI

These steps follow the MultiVI reference in the scvi-tools skill of Anthropic's bio-research plugin. MultiVI is a deep generative model for RNA-seq and ATAC-seq from the same cells. The steps assume preprocessed AnnData objects `adata_rna` and `adata_atac`, each with a `counts` layer, and imports of `scvi`, `scanpy` as `sc` and `mudata` as `md`.

**1. Match the cells and combine.** Keep the cell names shared by both objects, then wrap them in a MuData container.

```python
common_cells = adata_rna.obs_names.intersection(adata_atac.obs_names)
adata_rna = adata_rna[common_cells].copy()
adata_atac = adata_atac[common_cells].copy()

mdata = md.MuData({
    "rna": adata_rna,
    "atac": adata_atac
})
```

**2. Register the data.** The `modalities` dictionary maps `rna_layer` and `batch_key` to `"rna"` and `atac_layer` to `"atac"`. Supplying `batch_key` is optional.

```python
scvi.model.MULTIVI.setup_mudata(
    mdata,
    rna_layer="counts",
    atac_layer="counts",
    batch_key="batch",  # Optional
    modalities={
        "rna_layer": "rna",
        "batch_key": "rna",
        "atac_layer": "atac"
    }
)
```

**3. Create and train the model.** It has 20 latent dimensions and two layers each in the encoder and decoder. Training runs for up to 300 epochs in batches of 128, with early stopping at a patience of 10. Plot the `elbo_train` history to check training.

```python
model = scvi.model.MULTIVI(
    mdata,
    n_latent=20,
    n_layers_encoder=2,
    n_layers_decoder=2
)

model.train(
    max_epochs=300,
    early_stopping=True,
    early_stopping_patience=10,
    batch_size=128
)

model.history['elbo_train'].plot()
```

**4. Cluster in the joint space.** Store the latent representation, which spans both modalities, under `X_MultiVI`. Compute neighbors from it, then UMAP and Leiden clusters at resolution 1.0.

```python
latent = model.get_latent_representation()
mdata.obsm["X_MultiVI"] = latent

sc.pp.neighbors(mdata, use_rep="X_MultiVI")
sc.tl.umap(mdata)
sc.tl.leiden(mdata, resolution=1.0)
```